**Writing an error handler for a greenhouse monitor**

Sensor summaries for a commercial greenhouse come from an agent built on Claude Managed Agents (beta, header `managed-agents-2026-04-01`). The agent runs code in a `limited` cloud sandbox, and some of that code calls the Claude API. The developer wants one status code to catch for "not allowed from here."

No single code covers it. Certain Claude API calls fail from a `limited` cloud sandbox with 400, 403 or 404. Which one depends on the call, and on whether the key belongs to the session's organization or to another organization. Creating an agent returns 400 with the session's organization's key and 400 or 403 with another's. A file upload with another organization's key returns 404. Most of these errors arrive in stages from December 14, 2026. The documented failing calls are not every call that the API rejects, so the handler also needs a default branch.